**`client.beta.agents.update()`: arguments for a model switch**

`client.beta.agents.update()` (Python SDK, Claude Managed Agents beta) takes the ID and version of an agent you retrieved earlier, plus a `model` object:

```python
updated_agent = client.beta.agents.update(
    agent.id,
    version=agent.version,
    model={
        "id": "claude-opus-5-6",
        "effort": "medium",
        "inference_geo": "us",
    },
)

print(updated_agent.model)
```

The printed `updated_agent.model` shows the result. `effort` sets the effort level and `inference_geo` pins where inference runs; both are examples to change or remove. Add `"speed": "fast"` to keep fast mode on a model that supports it.